**The left arrow does nothing**

A colleague showed Ravi, a site reliability engineer, that the left arrow on a blank Claude Code prompt jumps to the overview of background jobs. On Ravi's machine it worked only some of the time. He eventually noticed it failed whenever his vim-style prompt was in NORMAL mode, so he switched to INSERT first every time.

The overview is agent view, which is in research preview and can also be opened with `claude agents`. Before v2.1.219, both the `←` gesture and its footer hint were INSERT-only, and `←` on an empty prompt in NORMAL mode did nothing. Claude Code v2.1.219 let people with vim editor mode on open agent view from NORMAL mode as well as INSERT, and showed the footer's `←` hint in NORMAL mode too. From that version on, Ravi can skip the mode switch.